**The multi-component workflow pattern in command-development**

The multi-component workflow pattern in plugin-dev's command-development skill combines agents, skills and scripts in one Claude Code slash command. Its example is a four-phase review:

```markdown
---
description: Comprehensive review workflow
argument-hint: [file]
allowed-tools: Bash(node:*), Read
---

Target: @$1

Phase 1 - Static Analysis:
!`node ${CLAUDE_PLUGIN_ROOT}/scripts/lint.js $1`

Phase 2 - Deep Review:
Launch code-reviewer agent for detailed analysis.

Phase 3 - Standards Check:
Use coding-standards skill for validation.

Phase 4 - Report:
Template: @${CLAUDE_PLUGIN_ROOT}/templates/review.md

Compile findings into report following template.
```

The `!` with backticks runs bash, `@` references a file, `$1` is the first argument, and `${CLAUDE_PLUGIN_ROOT}` resolves to the plugin's absolute path.